**`/law-student:cold-start-interview`**

`/law-student:cold-start-interview` is the first skill to run in the Law Student Plugin from Anthropic's claude-for-legal repository. It combines an about-you interview with a materials intake, and it concerns the individual student rather than an organization. The interview covers the student's classes, bar jurisdiction, study materials and learning style, which is either drill-me or explain-to-me.

```
/law-student:cold-start-interview
```

The command follows the pattern that every skill in the plugin uses: `/law-student:<skill-name>`.